**`read_only`, timestamps and `match.condition` on Claude Tag entries**

`read_only` is a boolean in each domain entry (allow or block entry) that the Claude Tag API returns, and it is `true` for a read-only entry. Beside it, `created_at` and `updated_at` are RFC 3339 timestamps for when the entry was added and last changed. `match.condition` holds an extra condition on the request, written in Common Expression Language (CEL). It is `null` when there is none, and the API can't set it. The Claude Tag API is a beta for Claude Enterprise organizations only.